Rafael's note-taking app connects to Model Context Protocol (MCP) servers, and he has just made it append one extra permission to the login request so that sessions can renew. Elsewhere in his code, a check compares requested permissions with the list that the server asked for. He wants to know what to test before release.

The extra permission is the `offline_access` scope, which explicitly requests a refresh token. MCP SEP-2207 (OIDC-Flavored Refresh Token Guidance, created 2026-02-04, Final) flags adding it as a security consideration called scope injection. Clients that add `offline_access` should ensure that it doesn't interfere with other scope-related logic or create unexpected authorization prompts.

Rafael should test his comparison check and watch which prompts users see. The SEP's permission to add the scope (a MAY) applies when the Authorization Server's `scopes_supported` contains it. Authoritative requirements live in the current MCP specification.